An airline's maintenance planning group wants Claude spend split by hangar. Its developer wrote a Python job that checks which label each claude.ai project carries, and one project fails every time with `404`, although the ID is correct and the project still exists.

```python
client = anthropic.Anthropic()

project_tags = client.beta.organization.apps.projects.tags.retrieve(
    "claude_proj_01KGp4eZNug9ri4kE35RSppq"
)
```

This call reads project tags, the key-and-value labels that classify Claude Enterprise usage and cost, through the Admin API (beta, for eligible Claude Enterprise organizations). One cause to check is whether the project is protected with trusted devices. The project tag endpoints return `404` for such a project, so its tags can't be read there. Switching to the `update` call doesn't help, because setting tags on it returns `404` as well. Being private is a separate matter: an Admin API key does read and set tags on private projects.